To show friendlier failure messages, a developer at a museum network matches on the English text of the errors that come back when staff label Claude projects by exhibition. She wants a specific field to branch on instead.

The Admin API for project tags (beta, header `ce-project-tags-2026-10-09`) returns errors in the standard error shape, and many `400` and `403` errors name their cause in `error.details.error_code`:

```json
{
  "type": "error",
  "error": {
    "type": "invalid_request_error",
    "message": "tags: every key must name a tag key defined in claude.ai's settings",
    "details": {
      "error_code": "unknown_tag_key"
    }
  },
  "request_id": "req_018EeWyXxfu5pfWkrYcMdjWG"
}
```

Most other errors have no `details` object at all, and that includes `404` errors. Her handler must allow for its absence. In Python, with the response already parsed into `body`:

```python
code = body["error"].get("details", {}).get("error_code")
```

When `code` is `None`, she falls back to the HTTP status.